Aisha, office administrator at a plumbing firm, has two Intuit logins, one personal and one for work. When she tries to link the firm's books to Claude, the connection fails. A coworker has a different symptom: Claude repeatedly asks him to reconnect.

Both are using the Intuit QuickBooks in Claude plugin, and each problem has its own fix. For a failed sign-in or connection, Aisha first checks that she is signing in with the Intuit account that has access to the QuickBooks company. Then she disconnects QuickBooks in Claude and connects it again. For the repeated prompts, her coworker disconnects QuickBooks, waits a moment, and reconnects once.

Disconnecting works the same way for both: open Plugins at claude.ai/plugins, find "Intuit QuickBooks," click the "..." button, and click "Disconnect." Questions about the Intuit sign-in itself go to Intuit.